The `/deep-research` workflow in Claude Code uses verifier agents to cross-check claims before it returns a cited report. When those agents can't check a claim, such as after a rate limit or an API error, the report lists the claim as unverified instead of counting it as refuted. The workflow requires the WebSearch tool and is subject to dynamic workflow availability: all paid plans (turned on in `/config` on Pro), Anthropic API access, Amazon Bedrock, Google Cloud's Agent Platform and Microsoft Foundry.